A single eligibility mark, carried on a customer's user profile, serves both Enterprise Frontier Safeguards (EFS) and zero data retention (ZDR) on Claude Platform. Because the two programs share it, a platform ending EFS for a customer has to consider ZDR before touching the mark. If the customer will be served with ZDR, the mark stays and only the traffic moves off EFS. For every other customer, the platform moves the traffic and then removes the mark.